Setting up configuration for an aquarium-care chatbot, a developer learns that the server will hold each chat in encrypted form between turns. He adds an empty environment variable for an encryption key and wonders what value belongs in it.

The chatbot uses message threads, a beta on the Claude Messages API that lets later turns send only new messages. While a thread's conversation, system prompt and tools are held in memory, they are encrypted under a server-managed key. The server manages that key, so the variable can go. What his request adds is the beta header `message-threads-2026-08-12` and the `thread` parameter:

```json
"thread": {"type": "create"}
```

The encrypted contents are never written to durable storage and are deleted no more than 1 hour after the thread's last use. Encryption does not change eligibility: message threads are not eligible for zero data retention.